Suppose an agency's Claude for Government tenant contains two active organizations. Who sets the seat tiers (each person's spend limits) and chooses the Claude products that members can sign in to? The owner of each organization does, separately. The tenant administrator won't find the **Seat tiers** or **Products** steps in the tenant setup wizard once there is more than one active organization. The place to complete them is each owner's organization setup wizard.